**When Anthropic brought Claude Cowork to web and mobile, it was staged by plan rather than switched on for everyone at once, wasn't it?**

Correct. In its changelog entry of July 7, 2026, Anthropic said it was rolling out Claude Cowork on web and mobile over several weeks. The Max plan came first in that order, and Anthropic said more plans would follow: "The Max plan comes first, and more plans follow."

The staged release covered an announcement labeled Beta and listed for Individual accounts. It extended Cowork beyond desktop and introduced sessions that run remotely and are saved to the user's Claude account.